**Captions that stream in while Claude operates a video editor**

A video production tool has Claude work an editing program on screen and also write long caption files through a custom `save_captions` tool. For streaming that tool's input, the shared API client adds the `fine-grained-tool-streaming-2025-05-14` beta header to every call. After the team adopts Claude Sonnet 5.6 and the `computer_toolset_20260801` computer use toolset, they get a 400 error.

On Claude Sonnet 5.6, that header returns a 400 error when combined with the toolset. Remove it. The replacement is a per-tool setting: put `eager_input_streaming: true` on each user-defined tool that needs it. In Python, where `save_captions_tool` holds the team's existing tool definition:

```python
save_captions_tool = {**save_captions_tool, "eager_input_streaming": True}
```

User-defined tools that don't need this streaming can stay as they are.